# Worked Example: Turning a Brief into a Posting Calendar

Stage 1 of the boutique example in canva-creator, a skill in Anthropic's small-business plugin, shows Claude converting a brief into a posting calendar for the sample shop Bloom & Thread.

**Starting point.** The brief is output from the content-strategy skill, already approved by the owner. It sets a product to push hard (linen summer dresses), one to hold steady (accessories), a seasonal opportunity (a back-to-school pivot on Aug 15), an offer, the channels, a cadence of three posts per week and the brand voice.

**The calendar.** Claude lays out the plan in five columns: date, channel, theme, asset type and caption angle. These are three of the rows:

| Date | Channel | Theme | Asset type | Caption angle |
|---|---|---|---|---|
| Jun 6 | Instagram story | Buy 2 get 1 offer | Story (16:9) | Offer urgency — swipe up |
| Jun 9 | Instagram feed | Linen styling tip | Square post | Education — "3 ways to style the linen midi" |
| Jun 11 | Facebook feed | Behind the scenes | Landscape post | Brand story — how they're made |

**Two patterns.** The asset type follows the channel: Instagram feed rows get square posts, Facebook feed rows get landscape posts, and Instagram stories get story assets. The caption angle, meaning the approach the caption takes, differs in each of the six rows the full example shows. Those rows cover product intro, social proof, offer urgency, education, brand story and lifestyle.

**Approval.** The calendar goes to the owner, who replies: "move Jun 11 to Jun 12, I'm posting about the sale that day. Otherwise great." Claude updates the calendar with the new date first and then proceeds to Stage 2, Canva asset generation.